# How to build a history of a Claude Code Security webhook

This procedure uses the Claude Compliance API to collect the recorded events for one Claude Code Security outbound webhook.

**1. Request the four webhook types.** Filter with `activity_types[]`, which can't be combined with `exclude_activity_types[]`. The query is split over lines here for reading.

```
GET /v1/compliance/activities
  ?activity_types[]=claude_code_security_webhook_created
  &activity_types[]=claude_code_security_webhook_updated
  &activity_types[]=claude_code_security_webhook_secret_updated
  &activity_types[]=claude_code_security_webhook_deleted
```

**2. Page to the end.** A page can hold fewer than `limit` activities while `has_more` is `true`, so continue until it is `false`.

**3. Group by `webhook_id`.** Each of the four types requires it, together with `actor`. Grouping on `scan_project_id` is unreliable, since that field is optional and nullable on all four.

**4. Take the coverage from the creation record.** Its optional `scope` says which scan projects in the workspace the webhook covers:

- `"all"`: any project, shared or private.
- `"organization_shared_projects"`: any project while it is shared with the organization.
- `"single_project"`: the project in `scan_project_id`, shared or private.
- `"unspecified"`: also a permitted value.

Scope can't be changed after creation, so the value found here holds for the rest of the history, whatever update records follow. Handle a missing `scope` as well, because records written before the field was introduced don't have it.

**5. List secret rotations separately.** A `claude_code_security_webhook_secret_updated` record means the webhook's HMAC signing secret was rotated. It is a different type from `claude_code_security_webhook_updated`, so a filter that names only the update type leaves rotation records out.